**Questions and answers: the statistics behind control bands**

These answers cover the monitoring loop in Stage 6: Maintain of Claude Academy's AI-native SDLC playbook, where a detection script invokes Claude when a metric breaches a band.

*What is a control band?*
It is a range around a metric's normal level. The script takes that level as the mean of the last 30 days of hourly readings, and it also computes sigma (σ), the standard deviation, which measures how far readings usually stray from the mean. The 1σ band ends at the mean plus one σ, the 2σ band at the mean plus two, and so on.

*How often does a healthy metric cross a band?*
If a steady metric follows a bell curve, chance alone produces these crossings at 720 readings a month:

| Band | Share of readings above it | Frequency |
|---|---|---|
| 1σ | about one in six | about four a day |
| 2σ | one in 44 | 16 a month |
| 3σ | one in 740 | one a month |

*What does Claude do at each band?*
Version-controlled config, a file named bands.yaml, sets the response tiers. At 1σ the script only logs, since crossings are so common. At 2σ it invokes Claude read-only to diagnose. At 3σ Claude may act, but only by opening a PR into the review gate or triggering a pre-approved runbook, because noise alone would trip even this tier about once a month.

*What about a metric that creeps upward and never reaches 3σ?*
The Western Electric rules, from a 1956 quality control handbook, catch that slow drift. They flag four of the last five readings above 1σ, or eight in a row above the mean. A drift rule counts as 2σ, so Claude diagnoses read-only.